For the hardest long-horizon work, the better choice is an Opus model rather than Claude Sonnet 5.5. Developers who do move an application from Claude Sonnet 5 to Claude Sonnet 5.5 need not plan a prompt rewrite as their first step. Their existing prompts should work well unchanged, and the techniques they learned for prompting Claude Sonnet 5 continue to serve as a reasonable starting point.